Backstage at a regional theatre, an agent plans lighting rigs and calls the venue's own code for fixture weights. One run hits its spending limit just as that code finishes a lookup, and the developer wonders whether the answer can still be delivered.

It can. A Claude Managed Agents session at its budget cap accepts settle events, which resolve work already in progress instead of starting new work. There are four:

- `user.tool_confirmation`
- `user.tool_result`
- `user.custom_tool_result`
- `user.interrupt`

The fixture lookup is a custom client-side tool, so its answer goes in as `user.custom_tool_result`. These four are the only events accepted at the cap, and anything that starts new work, such as `user.message`, gets a 400 naming that list. Delivering the result does not resume the session. Only changing or removing the budget does that.